Your region and your KMS key's ARN are among the values that replace the CloudFormation template's references in each role's permissions, if you build the IAM roles yourself for customer-owned storage on Amazon S3 under the Enterprise Frontier Safeguards beta. Trust policies get a single edit and otherwise stay as the template has them. That edit is the external ID, whose value the Claude Console shows under **Your own tooling** in the **Create in AWS** step.